For contact records in BoldTrail, the tool names listed for Claude include `getContacts`, `getFullContactDetailsById`, `getContactActivityStream`, `createContact` and `addNoteToContact`. For communication and campaigns, the names include `sendEmailToContact`, `bridgeCallToContact`, `listCampaigns` and `assignCampaignToContact`. All nine appear in the tool list of the BoldTrail plugin, which is meant for real estate agents, team leads and brokers who use BoldTrail.